**Q: Our escalation matrix and style guide already live in documents. How does the commercial-legal setup interview collect material like that?**

By asking for the document first. The cold-start-interview skill of the commercial-legal plugin (anthropics/claude-for-legal) tells Claude to assume such information is probably written down somewhere: company description, playbook, escalation matrix, style guide, handbook, jurisdiction list, matter portfolio. Claude is to prompt for a link or a paste before asking you to type anything from memory. For any answer longer than a sentence, the default ask is "Paste a link or a doc, or give me the short version." The skill's reasoning is that an interviewer who makes people re-type what they have already written has failed the first job of an interviewer.